Dev is writing a runbook for swapping credentials on the cluster where his research group runs long agent jobs. His checklist puts "switch off the old credential" immediately after "install the new one", with no gap.

For Claude Managed Agents self-hosted sandboxes on Kubernetes, that final step has to wait. After the new environment key is in the `cma-environment` Secret and the `cma-dispatcher` deployment has restarted, sandboxes that were already running still hold session tokens issued under the old key. Where revoking a key also ends the tokens issued under it, those sessions lose their work in progress.

Dev rewrites the last line of the runbook: revoke the old environment key once the sessions that started under it have gone idle. An analysis that began before the rotation can then finish on the token it already has.